An e-bike rental company's maintenance agent saves repair histories between sessions. The platform lead wants to control how often those files are copied back and whether removals carry over, and asks where each setting goes.

On Claude Managed Agents (beta) with self-hosted sandboxes, such files are a memory store, and the SDK's `EnvironmentWorker`, which executes tools on your infrastructure, has two options for syncing it:

| SDK | Sync interval | Delete propagation | Where it is set |
|---|---|---|---|
| Python | `memory_sync_interval` (seconds) | `memory_sync_deletions` | Constructor or `client.beta.environments.work.worker()` factory |
| TypeScript | `memorySyncIntervalMs` (milliseconds) | `memorySyncDeletions` | Options object |
| Go | `MemorySyncInterval` (duration) | `MemorySyncDeletions` | `environments.EnvironmentWorkerOptions` |

The interval governs how often local and remote files are reconciled, and delete propagation governs whether a locally removed file is deleted from the store. The interval's unit differs per language, so a number copied between SDKs needs converting.